**Q: I have the Claude widget on my Android home screen, but all it does is start a chat. Can I get one that counts the glasses of water I drink?**

Yes, but that's a different feature. Claude for Android can build custom home screen widgets, which are separate from the Claude widget that starts a new chat. Ask in a chat, for example, "Make me a home screen widget that tracks my water," or pick a template in Settings > Widgets in the Claude app. Once it's made, you add it to the home screen of your Android phone or tablet.

Custom widgets are in beta and available on the Pro, Max, and Ultra plans. An incognito chat can't make one, so use a regular chat.